# Internal help desk replies about self-hosted Claude Managed Agents

A platform team that runs a self-hosted Claude Managed Agents server might answer tickets like these.

**"I made an agent on our server, but the Claude Console doesn't list it."**
That's expected. The server stores resources in its own database, and the Claude Console doesn't display them. Open the console on our server to see the agent.

**"Can you bring over my hosted agents and last month's sessions?"**
We can't, because neither resources nor past sessions can be imported from the hosted service. Create your agents, skills, vault credentials, and memory stores again, then put the new IDs in your client.

**"My re-created agent was refused. It's identical to the hosted one and uses the `pdf` skill."**
The skill is the reason. A self-hosted server refuses any agent that names one of the prebuilt skills: `docx`, `pdf`, `pptx`, or `xlsx`. Get the skill's source from https://github.com/anthropics/skills, upload it as a custom skill, and use that custom skill in the agent.

**"My script that lists resources hung for about a minute and then got a `529`."**
The server was under load. In that state it holds a list request for up to 60 seconds before returning `529`. Read the `retry-after-ms` header and retry after that time. Requesting smaller pages, or sending fewer requests at once, reduces the load.

**"A friend at another company wants the self-hosted version. Where do they ask?"**
Their organization requests access to self-hosted Claude Managed Agents by contacting its Anthropic account team.